`serveStdio(createServer)` is the function in v2 of the Model Context Protocol (MCP) TypeScript SDK that serves a local server over standard input and output. It takes a factory function that builds the `McpServer`, reads requests on stdin, and writes responses on stdout. Because stdout carries the JSON-RPC stream, server code must never write there itself: one `console.log` corrupts the stream. Log messages go through `console.error` instead.

```typescript
import { serveStdio } from "@modelcontextprotocol/server/stdio";

serveStdio(createServer);
console.error("example-mcp-server running on stdio");
```